After a day of back-to-back customer conversations, an insurance broker has transcripts sitting in Dialpad and nothing recorded in Salesforce. He would like the gist of each conversation filed against the customer without retyping it.

The `call-logging` component of the Zapier for Sales plugin, on the Claude marketplace, is built for this. Through Zapier, it pulls call notes and transcripts from Plaud, Fathom, Fireflies.ai, Aircall and Dialpad. It then logs summaries in the CRM, the customer relationship management system, as notes or as tasks. The component is meant for requests such as "log my calls to Salesforce", so the broker can use those words in a chat. Dialpad is one of the five supported call sources, so his transcripts can be pulled and their summaries logged in Salesforce.